**Briefing: mandates and decision records in the MongoDB fraud-review agent**

**Subject.** "Fraud Review Agent with MongoDB Atlas and Claude Managed Agents" is a cookbook in Anthropic's claude-cookbooks repository. It builds a human-in-the-loop fraud-review agent on Claude Managed Agents, Anthropic's hosted agent runtime, with MongoDB Atlas as the system of record and audit backbone. Its support code is the `managed_agents/mongodb_on_cma` package.

**What the notebook defines.** The `requires_action` gate loop, the custom-tool handlers and the four retrieval pipeline builders are teaching code. All of them are written inline in the notebook instead of in the package.

**Mandate checks.** AP2 stands for Agent Payments Protocol. The package module `ap2_mandates.py` signs and verifies AP2 mandates, using ES256 JWTs. The notebook handles this module as "a crypto black box", in the package README's words: it calls `verify_mandates` and acts on the verdict that comes back.

**Decision and audit documents.** The code that shapes decision and audit documents is shared, and it is kept in `tools.py`. It has two users. One is the notebook's `record_decision` handler, and the other is the AP2 module.

**Credential placement.** According to the package README, the notebook's host-side handlers are where `pymongo` runs, so in that connection pattern the MongoDB credential `MONGO_URI` remains on the developer's side and is never in the agent context or its sandbox. The cookbook's Path B image, a self-hosted sandbox, is a separate arrangement in which `MONGO_URI` is a container environment variable.